A bootstrap server, the HTTPS endpoint that returns each user's Claude Desktop configuration, cannot use its own response to choose the script that generates bootstrap request headers. It also cannot use the response to switch off the consent prompt for the settings it delivers. Claude Desktop disregards both values when they arrive that way and reads them only from an MDM profile or the local configuration file. The two keys under this MDM-only rule are `bootstrapHeadersHelper` for the script and `trustBootstrapDelivery` for the prompt.